**Which Claude mobile builds put chat search text in the URL?**

Two ranges of versions do: Claude for iOS earlier than 1.260916, and Claude for Android earlier than 1.261123. In those versions, chat search sends the typed terms in the request URL.

For a Claude Enterprise organization with a customer-managed encryption key (CMEK), the consequence is that those terms might be recorded in logs outside your key. The cutoff number differs between the two platforms, so compare each device against the right one: 1.260916 for iOS and 1.261123 for Android. Updating the older apps keeps chat search terms out of the URL. Search boxes that look up projects, artifacts, or members by name are a separate case and also send terms in the URL.